Something about the replies from a gym's class-booking assistant seemed different this week, yet nobody on the team had deployed any code. Sofia wants to check whether anything on Claude Platform changed around the day that members first noticed.

The Claude Platform Release Notes are the place to look. They record dated entries that add or change a model, a feature, a parameter or a default, where a default is the value used when a request leaves a setting out. Since the entries carry dates, Sofia can read the recent ones and compare them with the day the reports began, paying attention to the model and parameters her Claude API requests rely on. The address is `https://platform.claude.com/docs/en/release-notes/overview.md`. A web fetch tool or `curl` returns it as Markdown, and an agent with the Claude Platform docs MCP server's tools should use those first.